# Worked example: finding a theme across interviews on electronic music

Anthropic's case study of Audience Strategies, a Claude Enterprise customer, includes one example of a research theme that surfaced when separate interviews were read together. The work was for the annual "State of Electronic Music" report.

**The material.** The team interviewed about 25 people, according to Rufy Ghazi, who is Music Research Lead at Audience Strategies and a DJ with ten years in the industry. Ghazi said that drawing the right insights from so many transcripts wasn't possible without Claude. The case study adds that processing this volume let the report carry more diverse voices, especially from emerging scenes and underrepresented communities.

**The process.** Transcripts from otter.ai were uploaded to dedicated Claude projects. Over a series of prompts, Claude summarized key takeaways, sorted insights under economic impact, cultural significance, and policy challenges, extracted quotes with unique perspectives, and identified emergent themes across multiple interviews.

**The connection.** The interviews held comments about neurodiverse communities gravitating toward electronic music, and also discussions of sound system experiences. Claude linked the two. Founder David Boyle said, "Claude helped us uncover a previously unexplored therapeutic dimension of electronic music."

**The follow-up.** The insight led to new research initiatives. They explore how specific BPM (beats per minute) ranges may create uniquely supportive environments for neurodiverse individuals, a possibility under study and not a settled result.

**The review.** Audience Strategies puts every piece of AI-generated content through its "CEO method": Check, Edit, and Own. Boyle said that the team stands by everything in the report and that any mistake is "on us, not on AI."